Claude Code builds an artifact, a live web page of a session's work, from the full context of that session. According to Anthropic's June 18, 2026 announcement, this context includes the codebase, the user's connectors and the conversation itself. The user therefore does not need to wire up data sources or stand up infrastructure. The user asks for a page, and Claude Code builds it from what already exists.